**Q: At the end of a Binder Gauntlet cluster run, what gets copied back, and what gets deleted?**

The cluster rules for Binder Gauntlet (anthropics/life-sciences) tell the Claude Code session to pull back tables and selected models, not whole prediction folders, and to keep `designs.csv` and `report.md` current in the working folder.

The session is to finish with nothing running. It removes the run's utility pod by name; that is the small sleeping pod that mounts the work volume so `kubectl cp` and `kubectl exec` have somewhere to land. The work volume at `/work` is treated more cautiously. It stays until you have copied what you need, and the session removes it, by name, only when you say so.